**BetaExternalStorage object (Claude API, beta)**

`BetaExternalStorage` is the Claude API object that represents an External Storage. It stands for a storage bucket located in the organization's own cloud account. Anthropic writes inference data to that bucket from each Workspace the External Storage is attached to. The object belongs to the beta organization API, and the Get External Storage endpoint, `GET /v1/organizations/external_storage/{external_storage_id}`, returns one of them.